**Measuring Claude API spend: the completed task as the unit**

Price lists quote tokens, but an application buys finished work. For that reason, spend on the Claude API is optimized in units of cost per completed task, not cost per token. The unit forces cost and quality into a single judgment, because a task only counts once it has been done.

Two effects make the per-token price a misleading guide. The first concerns turns. A Claude model with a higher sticker price can come out as the cheaper option when it finishes the job in fewer turns. The second concerns failure. When a cheaper model gets a task wrong, the failed attempt still bills its tokens. The retry is billed after that, and whatever the failure costs downstream comes on top. A lower rate per token can therefore produce a higher total.

With the unit settled, the ways of reducing spend, called levers, fall into two kinds. *Free wins* lower what you pay without lowering output quality. *Tradeoffs* exchange cost for intelligence, meaning the saving is paid for with some of what the model can do. Model choice belongs to the second kind, along with budgets, effort and multi-model architectures. Swapping to a cheaper model is consequently never a neutral accounting move: it changes capability, and its real price shows up only when completed tasks are counted against total spend.